Yusuf is planning a live-effects tool for Windows streamers and must budget the time each frame will cost before his filter even runs. He also worries that the interface will lag while frames are being converted.

The Zoom plugin's Windows Video SDK guide, in Anthropic's knowledge-work-plugins repository, covers this for the Raw Data Pipe, the Zoom Video SDK path that delivers YUV420 frames for the app to convert and draw. It estimates YUV conversion at ~5-10ms per frame at 720p. It tells developers to expect some frame drops at high resolutions. On memory, it suggests considering pre-allocated buffers, and on threading, it says to move the conversion off the UI thread. Yusuf can count those milliseconds as a baseline and plan to run the conversion away from his interface code.